The PDF.net plugin for Claude includes translation and filing among its capabilities. Its Claude marketplace listing says that it will "Translate full documents while keeping the layout," so the translation covers the whole document and the arrangement of the pages is retained. The plugin also organizes the user's pdf.net library, which it connects to directly, into folders.